Saving a streamed turn that included a summary takes two steps in Python: fetch the accumulated message, then append its content as the assistant turn. During the Claude Messages API stream itself, reply text is read from `delta.text` on `text_delta`, and the summary from threshold compaction (`compact_20260112`, beta `compact-2026-01-12`) is read from `delta.content` on `compaction_delta`, guarded as `delta.content or ''`. The accumulated message comes from `stream.get_final_message()` on the `stream` opened by `client.beta.messages.stream(...)`.

```python
message = stream.get_final_message()
messages.append({"role": "assistant", "content": message.content})
```